**Q: Our admin picks "Always awake" in claude.ai. What do I send for that through the Claude Tag API?**

Send an object for the `reply_mode` setting (`replyMode` in Java and PHP, `ReplyMode` in C# and Go), which controls how Claude takes part in a channel:

```json
{"type": "always_awake"}
```

A bare string returns `400`. The four types match these claude.ai labels:

| `type` | Label |
| --- | --- |
| `automatic` | **Respond automatically** |
| `mention_only` | **Only when @-mentioned** |
| `always_awake` | **Always awake** |
| `thread` | **Start a thread session for every top-level message** |

Be aware that `always_awake` might not be available in a given channel, and `thread` might not be available to your organization. The Claude Tag API is in beta, for Claude Enterprise organizations only.